A civil engineer, Sofia, saves her difficult questions for the keyboard. She assumes that talking aloud to Claude connects her to something lighter, fine for quick lookups but not for reasoning through a drainage design problem on the walk back from a site.

She doesn't have to hold those questions back. Voice mode, Claude's beta feature for spoken conversations, can use the same Claude models that she uses in text chat, so it can keep up with harder questions and not just quick ones. The models available to her in voice mode follow her plan.

One exception applies: Claude Fable is not currently available in voice mode. For work that she wants to do with Claude Fable, voice mode is not an option. To see her choices, Sofia taps the model selector while in voice mode.